**I want a history of our plugins from the Claude Compliance API. If someone switches a plugin off, does that show up as a deletion?**

No, switching off and deleting are different activity types in `GET /v1/compliance/activities`. A user who turns a plugin off for their own account produces `claude_plugin_disabled`, and turning it on produces `claude_plugin_enabled`.

Changes to the plugin itself have their own types:

- `claude_plugin_created`: a plugin was created.
- `claude_plugin_updated`: a plugin was updated.
- `claude_plugin_replaced`: a plugin was replaced.
- `claude_plugin_deleted`: a plugin was deleted.
- `claude_plugin_version_created`: a new version of a plugin was created.

Select the ones you want with the `activity_types[]` filter.